The `claude_agent_sdk/hosting/` directory in Anthropic's claude-cookbooks repository deploys the research agent from the notebook `00_The_one_liner_research_agent.ipynb`. It offers three tiers, each in its own subdirectory. Tier 1, in `docker/`, runs on local Docker or docker-compose. Tier 2, in `modal/`, uses a Modal Sandbox. Tier 3, in `kubernetes/`, runs one pod per session on your own Kubernetes cluster. The full narrative is in the notebook `07_Hosting_the_agent.ipynb`.